**Registering a plugin marketplace for a whole repository's team**

To have Claude Code register a marketplace for everyone working in one repository, commit a `.claude/settings.json` that records it. Registration happens for each teammate who trusts the folder. You produce that file by running the shell form of the add command a single time in the repository, with the `--scope project` flag:

```bash
claude plugin marketplace add your-org/your-marketplace --scope project
```